The International Rescue Committee's Claude pilot in Burkina Faso grew out of a higher-level need around visualizing the organization's data across sub-Saharan Africa. Kristy Crabtree, the IRC's global lead of technology for programs, told Anthropic in a customer Q&A that the IRC reached out to six different countries. Burkina Faso was among them, and in her words, "They were actually the ones that raised their hands first."